**The oracle as a pre-flight run**

An oracle, in an eval for a Claude API application, is an input known to be good: either the reference answers themselves or a variant that should score near 100%. It travels through the entire pipeline before the first full pass, and so does its counterpart, the null baseline, which is a known-bad input such as empty output. Both runs are cheap. If the oracle does not pass, the harness (the code around the model call) or the grader (the function that scores outputs) is broken.